The **Organization** view of the Data retention page in the Claude Console is where an organization on Claude Platform on AWS adds cloud resources for Enterprise Frontier Safeguards (EFS), which is in beta. Select **Organization** at the top of the page to reach it. Two kinds of resource go there. The first is a storage bucket that you own, and EFS can't be used without it. The second is your own encryption key, which you may leave out. Any workspace that has no key of yours uses an Anthropic-managed key.